A backend engineer named Lena is writing the route that Zoom calls after a user approves her app. She wants to reject forged requests, keep credentials out of the code, and record when tokens run out.

The example `/auth` route handler in the Zoom plugin's Zoom Apps SDK OAuth reference (Anthropic's knowledge-work-plugins repository) handles all three. As CSRF (cross-site request forgery) protection, it compares the returned `state` with the session's copy and answers HTTP 403 on a mismatch:

```javascript
if (state !== req.session.state) {
  return res.status(403).send('Invalid state');
}
```

Credentials come from the environment variables `ZOOM_APP_CLIENT_ID`, `ZOOM_APP_CLIENT_SECRET` and `ZOOM_APP_REDIRECT_URI`. After the token exchange, the handler stores the expiry as a timestamp, multiplying `expires_in` by 1000 and adding it to the current time:

```javascript
req.session.tokens = { access_token, refresh_token, expires_at: Date.now() + expires_in * 1000 };
```